**`allowed_tools` (Claude Agent SDK for Python)**

`allowed_tools`, an option of `ClaudeAgentOptions`, is a permission allowlist. Any tool named in it is auto-approved. Tools left out stay in Claude's toolset, and the decision about them falls through to `permission_mode` and `can_use_tool`.

```python
options = ClaudeAgentOptions(allowed_tools=["Read", "Write", "Bash"])
```

In this example Edit is unlisted, yet Claude still has it; only the automatic approval is missing. Blocking a tool requires `disallowed_tools`.